**Named ranges in xlsx-author**

xlsx-author, the headless Excel skill in the earnings-reviewer plugin of Anthropic's financial-services repository, includes a convention on named ranges, which are cells or groups of cells given a name in the workbook. The skill calls for one on any value that is referenced from a deck or memo. This rule appears among the conventions that the skill describes as mirroring `audit-xls`.